# Case study: Claude Opus 5.6 on three platforms

A company calls Claude Opus 5.6 through Claude Platform, Amazon Bedrock and Claude Models on Google Cloud (Google managed). Its platform lead hoped to write one retention statement for all three and found that each needed its own.

The baseline is that Claude Opus 5.6 requires 30-day data retention unless the organization qualifies to use it with Zero Data Retention (ZDR). Enterprise Frontier Safeguards (EFS), in beta, is ZDR in which encrypted Sealed Safety Data goes to a bucket the customer owns. An organization eligible for EFS can use it for Claude Opus 5.6. One that has a Legacy ZDR arrangement might not need EFS, and should check whether the model is usable under that arrangement.

For **Amazon Bedrock**, the lead noted that access to EFS comes through AWS. EFS there might not write Claude Opus 5.6 data to the bucket. Eligible customers can qualify for ZDR on this model with no bucket at all.

For **Claude Models on Google Cloud (Google managed)**, the contact is the Anthropic account team. Here too the bucket might not receive Claude Opus 5.6 data, and eligible customers can qualify for ZDR on the model without one. There is an extra step: even a customer that has a bucket should ask the account team to confirm ZDR for Claude Opus 5.6 before relying on it.

The lead also recorded a condition shared by those two platforms. For an organization that has a Business Associate Agreement (BAA) with Anthropic, EFS is not currently available on Amazon Bedrock or on Claude Models on Google Cloud (Google managed).